**Does the claude-for-legal worker-classification skill ship with each state's classification test built in?**

It does not. The `worker-classification` skill in Anthropic's claude-for-legal employment-legal plugin lists stating the law for any jurisdiction on its own among the things it does not do. Every test, factor and carve-out must come from verified current research. The skill describes itself as teaching the reasoning pattern: it supplies a structure for scoring each factor or prong against the facts of the proposed arrangement, and it tells Claude to populate the factors from the researched test. Each test is then recorded with a pinpoint cite and the date as of which it was verified.